`event.asAgentMessage()` gives an Anthropic Java SDK client the typed agent message from a Claude Managed Agents session stream, opened with `client.beta().sessions().events().streamStreaming(session.id())`. Call it after `event.isAgentMessage()` returns true. The message's `content()` holds blocks, and each block's `text()` is consumed with `ifPresent`, so the printing lambda runs only for blocks that hold text. The string itself comes from `textBlock.text()`.

```java
if (event.isAgentMessage()) {
    event.asAgentMessage().content().forEach(block -> block.text().ifPresent(textBlock -> System.out.print(textBlock.text())));
}
```